**Q: When Zoom App instances message each other through the SDK, do the Zoom plugin's examples just hand the state object over as is?**

They don't. In the Collaborate mode examples of the Zoom plugin for Claude (Anthropic's `knowledge-work-plugins` repository), the message travels as a JSON string in the `payload` field, wrapped with a `type` label. The receiver listens for `onMessage`, parses `event.payload` and checks `type` before applying anything:

```javascript
// Sender
await zoomSdk.postMessage({
  payload: JSON.stringify({ type: 'state-sync', data: state })
});

// Receiver
zoomSdk.addEventListener('onMessage', (event) => {
  const message = JSON.parse(event.payload);
  if (message.type === 'state-sync') {
    applyState(message.data);
  }
});
```

The plugin's shared counter example is built the same way, with `count-update` as its message type.